A developer running a chemistry tutoring app on claude-opus-5-5 has written a wrapper that notices when the model declines a question and resends it to a second model. She would like the API to do that retry itself and hand back one response.

Server-side fallback does this. It is a beta feature on the Claude API, and also in beta on Claude Models on Google Cloud (Anthropic managed). She turns it on by adding the `fallbacks` field to the request and sending the beta header `server-side-fallback-2026-07-01`.

Her model is covered. The supported models are claude-fable-5-2, claude-mythos-5-2, claude-fable-5-1, claude-mythos-5-1, claude-fable-5, claude-opus-5-6, claude-opus-5-5, claude-opus-5, claude-sonnet-5-6 and claude-sonnet-5-5.